`exclude_tools` accepts tool names and shields those tools from tool result clearing, the `clear_tool_uses_20250919` strategy in Claude API context editing (beta). The protection covers both halves of an interaction: the tool uses and their results are never cleared. By default the option is unset and no tool is excluded. Protected results continue to occupy context. This Python edit preserves everything from a tool named `web_search`:

```python
edit = {
    "type": "clear_tool_uses_20250919",
    "exclude_tools": ["web_search"],
}
```